A tech lead at a game studio wants two things from the AI in her GitLab pipelines: it should always respect the studio's naming rules, and it should do a different task in each job. She wonders where each kind of instruction belongs.

Claude Code for GitLab CI/CD, which is in beta and maintained by GitLab, is customized in two primary ways that match her two needs. The first is `CLAUDE.md`, a file at the repository root that defines coding standards, security requirements and project conventions; Claude reads it during runs and follows its rules. The second is a custom prompt, passed with the `-p` flag in the job, which carries task-specific instructions:

```yaml
script:
  - claude -p "Review this MR"
```

Her naming rules go into `CLAUDE.md`, and each job's task, such as review, implement or refactor, goes into its `-p` prompt.